**Q: Half of our staff aren't developers and have no use for the coding part of Claude Desktop on 3P. Can I remove it for them without breaking the regular Claude tab?**

Yes. Code, the embedded Claude Code interface in Claude Desktop on third-party (3P), is on by default. To turn it off, set `isClaudeCodeForDesktopEnabled` to `false` in the configuration that you deploy to those devices:

```json
{
  "isClaudeCodeForDesktopEnabled": false
}
```

Users on those devices can't open Code anymore, and the Claude tab isn't affected. The change doesn't erase history, though. Existing Code sessions and their conversations stay on users' devices, and the app deletes them after a period without activity if you set `codeSessionRetentionDays`.